**What can I do with groups, their admins and their members in the Zoom Users API?**

The Groups tag, one of four groupings in the Zoom plugin's Users API reference (Anthropic's knowledge-work-plugins repository), covers these areas among others:

- Groups: list (GET) and create (POST) at `/groups`, then GET, PATCH or DELETE on `/groups/{groupId}`.
- Admins: GET and POST on `/groups/{groupId}/admins`, and DELETE on `/groups/{groupId}/admins/{userId}`.
- Members: GET and POST on `/groups/{groupId}/members`, and PATCH or DELETE on `/groups/{groupId}/members/{memberId}`.
- Channels: GET on `/groups/{groupId}/channels`.

The path parameters differ: a single admin is addressed by `{userId}`, and a single member by `{memberId}`. Members have an update operation, while no PATCH is listed for admins.